# Quick reference card: entry points for tool runner streaming

The tool runner is a beta helper in the Claude SDKs that runs tools and manages the request/response cycle. Streaming delivers each turn (one API call) as a stream of events. This card lists how each language enters that mode.

| SDK | At creation | What you iterate |
| --- | --- | --- |
| Python | pass `stream=True` | the runner |
| TypeScript | pass `stream: true` | the runner |
| C# | nothing stream-specific | `runner.Streaming()` |
| Java | nothing stream-specific | `runner.streaming()` |
| Ruby | nothing stream-specific | `runner.each_streaming` |
| Go | use `client.Beta.Messages.NewToolRunnerStreaming` | `runner.AllStreaming(ctx)` |
| PHP | streaming not currently available | not applicable |
| Rust | no tool runner; use the manual loop | not applicable |

**Reading the rows**

Python and TypeScript settle the matter in the creation parameters. C#, Java and Ruby build an ordinary runner and then call a method on it. Mind the capital letter: `Streaming()` belongs to C# and `streaming()` to Java.

Go differs from both groups. It swaps the constructor, so `NewToolRunner` gives way to `NewToolRunnerStreaming`, and each outer pass over `AllStreaming(ctx)` is the event stream for a single API call.

The two bottom rows are empty for separate reasons. PHP has a tool runner that lacks streaming at present. Rust lacks the runner itself.

**One cleanup rule**

Java yields a `StreamResponse<BetaRawMessageStreamEvent>` per turn, and each one should be closed once it has been used. For a `BetaToolRunner` named `runner`:

```java
for (StreamResponse<BetaRawMessageStreamEvent> stream : runner.streaming()) {
    try (stream) {
        stream.stream().forEach(event -> IO.println("event: " + event));
    }
}
```

The `try (stream)` block performs the close, and `stream.stream()` is where the events come from.